**When `$.prompt.submit` resolves**

`$.prompt.submit`, the Claude Code mods API method that submits a prompt on a mod's behalf, doesn't start a turn while Claude is busy. It waits until the session is idle, starts a new turn, and resolves at the moment that turn starts. Because of this timing, a mod shouldn't `await` the call in a handler that runs while Claude is working. In such a handler, the JavaScript code makes the call and moves on:

```javascript
// In a handler that runs while Claude is working: no await
$.prompt.submit({ text: 'A background check needs your attention.' })
```